**Knowing when to stop reading a thread stream**

A client following a subagent's stream in Claude Managed Agents (beta) needs a signal that the thread has finished its turn. Loops over the session-level stream break on `session.status_idle`, but a loop over a single thread watches for the thread-specific counterpart. That event, sent as the turn completes and the thread becomes idle, is `session.thread_status_idle`. In the Python SDK, with `stream` opened by `client.beta.sessions.threads.events.stream`, the exit looks like this:

```python
for event in stream:
    if event.type == "session.thread_status_idle":
        break
```